A cautious general counsel worries that asking Claude to alter a setting might overwrite something before he understands the effect, or might drag him back through every setup question.

The `/corporate-legal:customize` skill in Anthropic's claude-for-legal repository (corporate-legal plugin) sets a fixed order for edits to the practice profile. Claude is to ask what he wants to adjust, show the current value, ask for the new one, explain what changes downstream, obtain his confirmation, and then write the value to the config. Writing comes last, after he has heard the consequences and agreed. One of the skill's guardrails covers his second worry: "One change at a time. Don't re-ask the whole interview." Claude closes by saying that the next output will reflect the change and asking whether there is anything else.